**My company has its own Anthropic organization. Which ID goes on the key?**

Use the ID that the platform company gave you, not your own. If you are a platform's customer creating an encryption key for Enterprise Frontier Safeguards (EFS) on Claude Platform, you create the key in your cloud account and send back its details. The platform takes care of the Claude Console steps and the guide sections titled "In Claude", so pass over those. Where the guide points you to Anthropic, go to the platform instead. These rules are part of the `customer-key-setup.md` instructions that the platform sends you.